After hitting the ceiling on simultaneous HTTPS tunnels, a platform administrator goes looking for a flag to raise it. Whether a setting exists depends on how Anthropic's Sandbox Runtime (SRT) is being run. In srt-proxy, which runs SRT's HTTP proxy on its own with no sandboxed child, the resource limits are fixed: the cap stays at 256 TLS-terminated tunnels and the TLS handshake deadline at 10 seconds after the CONNECT. SRT's full sandbox mode makes those two values configurable. It sets the tunnel cap with `network.tlsTerminate.maxTunnels` and the handshake deadline with `handshakeTimeoutMs`. An administrator running srt-proxy has to keep the workload within the fixed limits.